# Briefing: enabling Claude models on Vertex AI and Bedrock for the Office add-in

**Why it matters.** The setup guide of the `claude-for-msft-365-install` plugin warns that a Claude Office add-in manifest aimed at a model that isn't enabled will deploy fine and then fail silently when a user sends a first message. The wizard therefore verifies a model before deployment: Claude Sonnet 4.5 or Claude Opus 4.5 or newer, and for Outlook, Claude Opus 4.7 or Claude Sonnet 5 or newer.

**Vertex AI.** Enablement is manual, the guide says, because accepting the EULA has no API. The admin opens Model Garden at `https://console.cloud.google.com/vertex-ai/publishers/anthropic?project=<PROJECT_ID>` and looks for **Enabled** in their region. Where the page shows "Request access", they click through, accept the terms and wait.

**Bedrock.** According to the guide, AWS no longer has a per-model access page and serverless models are enabled by default. Two one-time steps remain:

1. A use-case form per account for Anthropic models. Submitting it from an AWS Organization's management account covers the member accounts.
2. An AWS Marketplace subscription for each model, created the first time an identity holding `aws-marketplace:Subscribe`, `ViewSubscriptions` and `Unsubscribe` invokes it in the account.

`ClaudeBedrockAccess`, the IAM role that the wizard creates for the add-in, holds none of those permissions, so an admin who has them makes the first call.

**The Bedrock trap.** One successful reply is not proof. AWS completes the subscription in the background, so a first prompt can be answered even if the subscription later fails, as when the account lacks a valid AWS Marketplace payment method. The admin sends a playground prompt to a Claude 4.5+ model (Opus 4.7+ or Sonnet 5 for Outlook), then another 15 minutes later, once for every model users should be able to pick.